"Web Lifecycle and Event Model" is a Contact Center web reference file in the Zoom plugin, a partner-built Claude plugin kept in the anthropics/knowledge-work-plugins GitHub repository. The file describes four runtimes and gives each one an ordered list of lifecycle steps. They are the Contact Center App Runtime (Zoom Client), the Web Campaign SDK Runtime, the Video Client Runtime and the Smart Embed Runtime. The plugin as a whole is meant for planning, building and debugging Zoom integrations.